**Hang on. The anthropic-sdk-ruby contributor guide says never to rewrite a caller's request, but `adapt_request` moves fields around. Isn't that a violation of its own rule?**

It isn't. In the Anthropic Ruby SDK, the Bedrock and Vertex platform clients use `adapt_request` for protocol translation: `model` moves into the URL, and `anthropic_version` and `anthropic_beta` move into the body. The repository's CLAUDE.md classes this as "mapping, not rewriting." The rule it sits beside forbids validating, hoisting, merging, reordering or dropping parts of what the caller built, and CLAUDE.md explicitly places this protocol translation outside that prohibition.